To start restricting which desktop extensions a Team or Enterprise organization can use, an Owner or Primary Owner begins inside the Claude Desktop app. Clicking their initials or name in the lower left corner leads to Organization settings, where they open Connectors and move to the "Desktop" tab. The switch to turn on there is labeled Allowlist, and it enables the desktop extension allowlist for the organization.